`claude_ai_skill_publish_policy` is the `type` of the `ClaudeAISkillPublishPolicy` update, which records a change to the Claude.ai organization skill publish policy. The Claude Compliance API returns it from `GET /v1/compliance/activities`, inside the `updates` array of a `ClaudeOrganizationSettingsUpdated` activity. Its `current_value` is the policy immediately after the change and its `previous_value` is the policy immediately before it. Neither is a boolean: each optional field is `"off"`, `"open"`, `"review"`, `"unspecified"` or null.

```json
{
  "type": "claude_ai_skill_publish_policy",
  "current_value": "review",
  "previous_value": "open"
}
```